**New to this: what program actually runs inside the Claude apps gateway container, and does it report back to Anthropic?**

The host process is the Claude Code CLI itself, running as `claude gateway`. It operates under the same third-party rules as Claude Code deployments on Amazon Bedrock and Google Cloud's Agent Platform, and it doesn't send telemetry to Anthropic. Check the version you pinned in your image, though. Before v2.1.227, the host process sent startup telemetry and one `HEAD` request at boot. This answer covers only the gateway's own process. The Claude Code CLIs on developers' machines are separate, and they can still send some traffic to Anthropic, such as version checks, unless you turn it off.